# Troubleshooting guide: where Claude Code reports configuration and saving problems

Claude Code 2.1.217 through 2.1.219 added diagnostics and validation rules. Match the symptom to the place to look.

**An MCP server will not connect.** Run `claude mcp list` or open `/mcp`. Both gained the HTTP status and error text for failed connections in 2.1.219. Also watch for the warning, added in that release, about MCP config values with hidden whitespace at the start or end.

**A server passed with `--mcp-config` is missing.** Config validation may have skipped the entry. In a headless run with stream-json output, 2.1.219 lists skipped entries under `mcp_server_errors` in the init event. Terminal runs print a startup warning.

**A `${VAR}` entry in a managed MCP allowlist or denylist resolves unexpectedly.** Check where the variable is defined. Version 2.1.219 stopped using settings-file env for these entries and reads the startup environment and managed-settings env.

**Nested subagents are absent from stream-json output.** Set `--forward-subagent-text`. With it, 2.1.219 forwards subagents spawned at depth 2 and deeper, keyed by the `tool_use` id of the Agent call that spawned them.

**An agent markdown file is rejected.** Look for `:` in the agent name, which 2.1.218 disallowed because plugin namespacing reserves it. In skill and plugin frontmatter, that release accepts `yes`/`no`/`on`/`off`/`1`/`0` in any letter case as booleans, alongside `true`/`false`.

**Transcripts are not being saved.** Since 2.1.217, a warning appears when transcript writes are failing, for example on a full disk, or when session saving is off because of an inherited environment variable.

**The login-expiry warning seems late.** Version 2.1.217 moved it from 5 days before expiry to 3.